**`first_id` in the Claude API List Models response**

`first_id` appears at the top level of the Claude API's List Models response (`GET /v1/models`) and contains the ID of the first item in the `data` list, as a string or null. Its use is backward pagination. Supplying it as the `before_id` query parameter returns the page of results immediately before that model. Here `$FIRST_ID` stands for the `first_id` value of the page already retrieved:

```bash
curl "https://api.anthropic.com/v1/models?before_id=$FIRST_ID" \
    -H 'anthropic-version: 2026-10-21' \
    -H "Authorization: Bearer $ANTHROPIC_API_KEY"
```